The query string for `https://auth.claude.com/oauth/authorize` in Sign in with Claude (a Claude Platform beta) holds eight parameters. Two never vary, three describe your app, and three are new for each sign-in. The PKCE code verifier, the random secret behind `code_challenge`, is not among them and must be left out. In Python, with `urlencode` from `urllib.parse` and your app's values in `CLIENT_ID` and `REDIRECT_URI`:

```python
query = urlencode(
    {
        "response_type": "code",
        "client_id": CLIENT_ID,
        "redirect_uri": REDIRECT_URI,
        "scope": "openid email",
        "state": state,
        "nonce": nonce,
        "code_challenge": code_challenge,
        "code_challenge_method": "S256",
    }
)
```